**Is there a Claude plugin for someone who wants to teach older adults how to use their phones? I volunteer at a community center and have no idea where to start.**

Yes. The Claude marketplace lists a plugin called Senior Digital Skills Class, made by Lex from SigmaStudioz. Its stated purpose is to help you plan, fund, run and measure a hands-on digital-skills class for older adults. Those four verbs span the whole job of a class organizer: working out the class beforehand, finding money for it, delivering the sessions and checking the results afterward. The listing has an "Add to Claude" button for adding the plugin.